Jackson's `required = false` setting on `@JsonProperty` has no effect when the Claude Java SDK derives a structured outputs schema from a class. Structured outputs makes Claude return JSON that fits a schema, and class-derived schemas list all properties as required.

```java
static class Contact {
    public String name;

    @JsonProperty(required = false)
    public String nickname;
}
```

The SDK ignores the `false` value here, so `nickname` is just as required as `name` in the generated schema.